**When `purview_sensitivity_labels` is null**

`purview_sensitivity_labels`, a field on uploaded files in the Compliance API's Get chat messages response, describes the Microsoft Purview sensitivity labels that a file had at upload. The field is null when no answer is available. One cause is timing: Anthropic had not enabled the field for the organization when the file was uploaded. A project file always has null here. A null value therefore says nothing about whether the file was labeled, since only type `found` with an empty `labels` list means that it had no label.